`entra_sso=1` is the manifest setting that per-user extension attributes depend on in the Claude Office add-in. These attributes are values written on a user's Azure AD account and delivered in the user's Entra token. When the manifest lacks `entra_sso=1`, the add-in never acquires that token, so it never reads the attributes. The failure is silent: the values simply do nothing.